The inventory step of `modernize-assess`, in the code-modernization plugin for Claude Code, has two fallbacks for machines without `scc`. The first is `cloc legacy/$system`, after which Claude works out the COCOMO index itself as `2.94 × KSLOC^1.10`. If `cloc` is absent too, Claude counts with `find` + `wc -l` by extension and ranks complexity by decision keywords: `IF`/`EVALUATE`/`PERFORM` for COBOL, and `if`/`for`/`while`/`case`/`catch` for C-family languages. The command requires Claude to state which tool it used.